Three functions each see part of an international hire. HR has the compensation benchmarks but misses Day 1 compliance requirements. Finance has the cost model but misses what triggers employee representation. Legal has the employment-law questions but misses permanent establishment (PE) risk, a tax exposure. Because no one at a scaleup owns the whole picture, the work gets done sloppily. That is the stated reason behind the `international-expansion` skill in the employment-legal plugin of Anthropic's claude-for-legal repository.